The second install in a certificate option change on an MCP tunnel in Claude Enterprise is the one that replaces the running install. Set it up with the new certificate option and, on Helm, with any `gateway.replicaCount` that you chose to stay within three tunnel clients (pods and hosts). Follow the Helm setup or the Docker Compose setup from start to end, treating it as another install of an existing tunnel.